The Robin (Workplace) integration for Claude has tools for workplace planning, which covers stack planning (how a building's desks divide across floors and departments) and scenario planning (draft seat assignments that leave the live floor plan untouched). These features are for workplace teams with Robin's planning permissions. The planning tools include the following seven:

```
graphql-mcp-server-create-stack-plan
graphql-mcp-server-add-stack-plan-variation
graphql-mcp-server-discard-stack-plan
graphql-mcp-server-create-allocation
graphql-mcp-server-create-building-draft
graphql-mcp-server-assign-people
graphql-mcp-server-get-draft-assignments
```